To save a lookup, Diego plans to have his gateway read a sender's public key out of the first incoming message and remember it for checking later signatures.

The MCP Events extension (SEP-3415, created 2026-10-05, status Final) rules that out. Servers may optionally add an ed25519 `v1a,` signature to webhook deliveries, and the public key that verifies it MUST be discovered from an origin the client already authenticates. It never comes from the verification challenge or the delivery body, because an attacker controls those and the scheme would become trust-on-first-use.

Diego's gateway should instead fetch the server's Server Card, where the signing keys are published, from the same origin it connects to for MCP. It MUST NOT use keys from a card hosted on another origin or reached through a cross-origin redirect, as the Server Card specification requires for security-relevant extension information.